**Claude picks my `search_orders` tool when it should pick `lookup_invoice`. How do I fix that?**

*I'm new to tool use on the Claude API. Both tools have descriptions, and both are accurate, yet the wrong one gets called.*

Two descriptions can each be accurate and still be ambiguous as a pair, and description ambiguity is the likely cause when Claude calls one tool in place of another. Sharpen them so they differ by WHEN to use each tool, and not only by WHAT it does. "Finds purchase records" could describe either of your tools. Compare that with "Use when the user asks about shipping or order status" for `search_orders` and "Use when the user asks about a bill or payment" for `lookup_invoice`. The second pair states the situation that calls for each tool.